Kenji writes data pipelines for a weather startup whose systems live in a Google Cloud project. He plans to use the Google-managed route to Claude and expected an address ending in `/v1/messages`, so he is unsure how to assemble the real one.

Creating a Claude message on Google Cloud (Google managed) is a POST request to:

```
https://aiplatform.googleapis.com/v1/projects/$ANTHROPIC_VERTEX_PROJECT_ID/locations/global/publishers/anthropic/models/claude-opus-5-5:rawPredict
```

Read from left to right, the path holds five things. The project ID follows `projects/`, supplied here by `$ANTHROPIC_VERTEX_PROJECT_ID`. The location is `global`. The publisher is `anthropic`. The model is `claude-opus-5-5`. The method, `:rawPredict`, is attached to the model ID with a colon. Kenji puts his own project ID in the variable and sends a Messages API body, with `max_tokens` and `messages`, to that URL.